**My script deletes a Claude Enterprise member's existing spend cap before creating the new one, so we don't end up with duplicates. Is that step needed?**

No, you can drop the delete. In the Spend Limits API, `POST /v1/organizations/spend_limits` sets a per-user override, meaning a spend limit placed on one specific member, and it works as an upsert. The key is the `(scope, period)` pair: the scope identifies the user, and the period is the recurring window over which spend is capped. If that user already has a limit for that period, posting a new one overwrites it in place. Otherwise the override is created.

The request needs an Enterprise Admin API key with the `write:spend_limits` scope, and the API is limited to Claude Enterprise organizations.